**Starting, stopping and naming a Remote Control session**

To give a Claude Code session a name, use `/rename`; typing a name after the Remote Control command will not do it. On December 14, 2026, version 2.1.347 made that text a message for Claude, sent as Remote Control is switched on. The same release provided a way to switch the feature off. The two forms are `/remote-control <message>` to turn it on and send the message, and `/remote-control off` to end it.